To see further back in her organization's Claude events, a developer at a board-game publisher keeps raising the page size and skipping the rows she already has. A tiny two-step experiment shows the intended way.

The Compliance API Activity Feed pages with cursors, opaque markers returned as `first_id` and `last_id`. The first call gets the two newest activities. The second passes the first response's `last_id`, unchanged, as `after_id` and gets the next older page.

```bash
curl --fail-with-body -sS \
  "https://api.anthropic.com/v1/compliance/activities?limit=2" \
  -H "x-api-key: $ANTHROPIC_COMPLIANCE_ACCESS_KEY" \
  -H "anthropic-version: 2026-10-21"

curl --fail-with-body -sS -G \
  "https://api.anthropic.com/v1/compliance/activities" \
  -H "x-api-key: $ANTHROPIC_COMPLIANCE_ACCESS_KEY" \
  -H "anthropic-version: 2026-10-21" \
  --data-urlencode "limit=2" \
  --data-urlencode "after_id=$LAST_ID"
```

Returning to the previous page means sending `first_id` as `before_id`. A single request may set `after_id` or `before_id`, never both, and the walk ends when `has_more` is `false`.